**Q: No answer from Claude support yet. With other vendors I file a second ticket to get attention. Same trick here?**

It tends to backfire. Opening a second request for the same problem creates a duplicate, the duplicate has to be re-triaged, and that usually slows the answer down. Anthropic asks Claude support users to keep one conversation per issue.

When you haven't heard back, reply in your existing conversation instead. You can do that in the support messenger or by answering the email thread, since both belong to the same conversation. Your reply moves the request back into the queue with its history intact.